Priya has used Claude Code in her terminal for a year. She now juggles four bug fixes at once in separate terminal tabs and finds it hard to read large diffs as scrolling text. She wonders whether a graphical app would mean giving up the tool she knows.

It wouldn't. The Code tab of the Claude Desktop app runs the same underlying engine as the Claude Code CLI, with a graphical interface on top. Desktop is the better choice for managing parallel sessions in one window, arranging panes side by side, and reviewing changes visually, which covers Priya's situation. The CLI remains the right tool when she needs scripting or automation, or simply prefers a terminal workflow. She doesn't have to pick one: the CLI and Desktop can run at the same time on the same machine and the same project.